`limit` is an optional numeric query parameter of the List Deployments endpoint, `GET /v1/deployments`, in the Claude API's Managed Agents beta. It sets the maximum number of deployments returned per page. The default is 20, and the highest allowed value is 100. The following request asks for the largest page size.

```bash
curl "https://api.anthropic.com/v1/deployments?limit=100" \
    -H 'anthropic-version: 2026-10-21' \
    -H 'anthropic-beta: managed-agents-2026-04-01' \
    -H "Authorization: Bearer $ANTHROPIC_API_KEY"
```